A freelancer maintains a PHP booking system for a chain of yoga studios and wants Claude to carry out multi-step jobs in a cloud environment. Her first attempt was a hand-written wrapper around raw HTTP calls, and she would rather use an official library.

The Anthropic PHP SDK covers Claude Managed Agents, the beta feature built on persistent agents, environments and sessions. It is installed through Composer together with the Guzzle package, in one command:

```bash
composer require "anthropic-ai/sdk" "guzzlehttp/guzzle"
```

Both names go on the line: `anthropic-ai/sdk` and `guzzlehttp/guzzle`. Once they are installed, she creates a client:

```php
use Anthropic\Client;

$client = new Client();
```

The Managed Agents methods are then reached under `$client->beta`, such as `$client->beta->agents->create` and `$client->beta->sessions->create`. Code that calls `::with()` builders without a `type:` argument needs SDK 1.0.0 or later.